**Can I run Claude's browser actions in parallel and reply only to the interesting ones?**

*A turn often has a `left_click`, a `type` and a `screenshot`. Only the screenshot seems worth sending back.*

No on both counts. When you handle calls from the Claude API's browser toolset (`browser_toolset_20260801`) yourself, execute them in the order Claude sent them. Then put one `tool_result` per call into the next `user` message. For your example that means three results, and each of the three must echo `"toolset_name": "browser"`.

Skipping any call gets the next request rejected. This holds even when an action fails: the failed call and the ones you didn't run after it still need results, flagged with `is_error: true`.